# How to Read SEP-1686 Before Implementing MCP Tasks

Anyone building long-running operations on the Model Context Protocol (MCP) is likely to come across SEP-1686, the "Tasks" proposal that Surbhi Bansal and Luca Chang authored. These steps keep its role clear.

**1. Interpret the status correctly.** SEP-1686 was created on 2025-10-20 as a Standards Track proposal without a sponsor, and its status is now Final. Final means that the text is preserved as the design was accepted. It is a historical record of the experimental tasks feature that shipped in the `2025-11-25` specification.

**2. Take requirements from the current specification.** Protocol changes made after finalization do not appear in SEP-1686. Where you need to know what an implementation must do, the current MCP specification and its changelog are authoritative.

**3. Check where tasks are defined for your target.** The `2025-11-25` specification carried tasks as an experimental feature. The draft specification takes them out of the core protocol and places them in an extension named `io.modelcontextprotocol/tasks`, which SEP-2663 defines. Work aimed at the draft specification should follow that extension.

**4. Treat the code samples as illustrations.** The examples in SEP-1686 are pseudocode written against the v1 SDKs, and they are non-normative. They convey the intent of the design and set no requirements for clients or servers.

**5. Use the proposal for its reasoning.** SEP-1686 remains the place to learn why tasks, which let a client query the state and results of work by task ID, were proposed and which problems with long-running tool calls motivated them.